A developer building an internal research tool starts an agent session and then has no view of what happens inside it. Her dashboard stays blank, and she wants to watch the activity arrive over one open connection.

Since the session runs on Claude Managed Agents (in beta), the Stream Events endpoint on the Claude API fits. She sends a GET request with the session's id placed in the URL path:

```
GET https://api.anthropic.com/v1/sessions/$SESSION_ID/events/stream
```

The endpoint returns the session's events as server-sent events. Among them are user messages, custom tool calls by the agent and periodic usage snapshots, which her dashboard can display. If the session is deleted, a `session.deleted` event ends the stream and no further events are emitted for that session. The documented example request also sends the beta header `anthropic-beta: managed-agents-2026-04-01`.